# Worked Example: Trimming a Patch with a Three-Call Self-Correction Chain

A developer uses Claude Opus 4.5 through the Claude API to add a `sort_order` option to a product listing endpoint. Claude Opus 4.5, like Claude Opus 4.6, has a tendency to overengineer, so the developer sets up self-correction, the most common prompt chain: draft, review against criteria, refine. Every step is a separate API call.

**Call 1: draft.** Claude writes the patch, and the developer logs it.

**Call 2: review.** The developer supplies two rules from Anthropic's sample prompt against overengineering as the criteria:

```text
- Documentation: Don't add docstrings, comments, or type annotations to code you didn't
change. Only add comments where the logic isn't self-evident.

- Defensive coding: Don't add error handling, fallbacks, or validation for scenarios
that can't happen. Trust internal code and framework guarantees. Only validate at system
boundaries (user input, external APIs).
```

Suppose the draft contains four additions. The criteria sort them this way:

| Addition | Verdict | Reason |
| --- | --- | --- |
| Check on the `sort_order` value sent by the user | Keep | User input is a system boundary. |
| Null check on a value that an internal function always returns | Remove | The scenario can't happen. |
| Type annotations on an untouched function | Remove | That code wasn't changed. |
| Comment explaining a non-obvious tie-break rule | Keep | The logic isn't self-evident. |

**Call 3: refine.** Claude revises the patch based on the review.

Because the steps are separate calls, the developer can evaluate the review before acting on it, or branch and skip the third call when nothing needs removal.